**Q: I've always assumed API discounts are either/or. We already use prompt caching with Claude. Do we give that discount up by moving non-urgent work to the Batch API?**

You don't have to choose. On the Claude API, the Batch API discount and the prompt caching discount can be combined. Prompt caching reduces what you pay for repeated context, while the Batch API suits tasks that aren't time-sensitive. Used together, they save significantly compared with standard API calls. Two cautions apply when you estimate the total. The price of a cache read differs by model, so use the rate for your specific model. Also, the Batch API discount doesn't apply to Claude Managed Agents sessions, which are stateful and interactive and have no batch mode.